**I restricted methods and paths in our Claude Tag bundle for sessions behind the self-hosted Agent Proxy. Is that a complete lock on what a credential can do?**

It isn't sufficient by itself, because the destination host may accept requests that the bundle doesn't allow. This can happen when the host honors an override, like the `X-HTTP-Method-Override` header or a `_method` parameter. It can also happen when the host ignores letter case or `;` parameters.

Add three protections. Restrict each credential's permissions at the service itself. Allow just the paths that sessions need, as opposed to allowing a prefix and blocking part of it. For sessions that go through the self-hosted Agent Proxy (public beta), strip override headers as well.